# Troubleshooting the Beta Tool Runner in the Anthropic Go SDK

These entries concern `BetaToolRunner`, which runs the conversation loop between Claude and your tools, and the `toolrunner` package, which defines those tools.

**The run ended and no tool was executed.** Look at the final message's `StopReason`. The runner executes tools when the reason is `tool_use`. Reasons such as `end_turn` or `max_tokens` finish the loop, and that last message is returned without running tools.

**A turn was sent back unchanged.** This is expected when the `StopReason` is `pause_turn` or `compaction`. The runner returns the turn as it is so that the server can resume it, and the loop continues.

**A `NextMessage()` loop dereferences nil.** `NextMessage` advances the conversation by one turn. It signals completion with a `nil` message, so test for that before reading any field:

```go
for {
	message, err := runner.NextMessage(ctx)
	if err != nil {
		log.Fatal(err)
	}
	if message == nil {
		break // Conversation complete
	}
	// Process the message...
}
```

**The input doesn't suit a struct.** Give the handler an input type of `json.RawMessage` or `[]byte` and parse the JSON yourself. `toolrunner.NewBetaToolFromBytes` pairs well with this, since it takes the JSON schema as bytes in its third argument:

```go
schemaBytes := []byte(`{
	"type": "object",
	"properties": {
		"city": {"type": "string", "description": "The city name"}
	},
	"required": ["city"]
}`)

rawTool, err := toolrunner.NewBetaToolFromBytes(
	"process_data",
	"Process raw JSON data",
	schemaBytes,
	func(ctx context.Context, input json.RawMessage) (anthropic.BetaToolResultBlockParamContentUnion, error) {
		var data map[string]any
		json.Unmarshal(input, &data)
		return anthropic.BetaToolResultBlockParamContentUnion{
			OfText: &anthropic.BetaTextBlockParam{Text: "processed"},
		}, nil
	},
)
```

**Assigning `NewBetaToolFromBytes` to one variable fails to compile.** The function returns two values, the tool and an error, so it needs both `rawTool` and `err` on the left.